When hooks in managed settings fail to load in a non-interactive host such as Claude Desktop, a warning now shows up in the conversation. Someone deciding whether to trust a folder is likewise told, by a warning in the trust dialog, where that folder declares its hooks. These two notices about hooks arrived together in version 2.1.329 of Claude Code.